To browse what can be installed in Claude, a user starts from either of two entries in the left sidebar, "Customize" or "Plugins," in Claude or in Claude Desktop. Web users can instead go straight to claude.ai/customize. From there they pick Skills, Connectors, or Plugins, depending on what they want to see, and then open Discover. This path leads to Claude's unified directory.